`anthropic_access` and `cmek_preserve` answer different questions in Access Transparency, the Compliance API record of Anthropic's access to customer content. The first reports human views by Anthropic employees, so model serving, safety classifiers and abuse-detection pipelines never generate it as they process content in normal operation. A feed without it says nothing about whether content was processed. The second is a preservation record, and preservation initiated by automated processing does generate it.